Which topics took up a person's time with Claude, and on what day and at what hour were they most active? A monthly recap in Claude's settings answers these questions and adds a few observations about how the person works with Claude. Announced in beta on July 9, 2026, in the Claude changelog, the recap is called Reflect.